**Q: Automatic caching vs. explicit breakpoints in the Claude Messages API: when would I pick the second?**

Pick explicit cache breakpoints when you need fine-grained control over exactly what gets cached. A breakpoint is the position where the cached prompt prefix ends, and you set an explicit one by placing `cache_control` directly on an individual content block.

Automatic caching works differently: a single top-level `cache_control` field makes the system put the breakpoint on the last cacheable block and advance it as the conversation lengthens. That suits a growing chat history. If you would rather decide where the cached prefix ends, for example after a long stretch of background material and before a question that changes on each call, mark that block yourself.